**Where does the 90-day number come from? I keep running into it while planning a CA change for our MCP tunnel.**

It comes from the lifetime of the server certificate. When you supply a certificate authority (CA) and its key to a Claude Enterprise MCP tunnel, the setup component uses that CA to issue the proxy's server certificates, each valid for 90 days. Setup refuses a CA that would expire sooner than that.

The number shows up in your plan twice. First, finish the replacement more than 90 days before your CA's expiry date. Second, your way back has the same floor: after a replacement, you can return to the old CA only while it is still active and has more than 90 days left. A revoked old CA, or one with 80 days remaining, can't serve as a fallback.